**Comparing the creation, deletion, and retrieval tools of the Ninout connector**

The Ninout connector for Claude, which builds and analyzes forms on the Ninout platform, lists tools that fall into three groups by name: those that create or add elements, those that delete them, and those that retrieve information. Many creation tools have a deletion counterpart with a matching noun.

| Create or add | Delete |
|---|---|
| `create_question` | `delete_question` |
| `add_answer_item` | `delete_answer_item` |
| `create_sub_item` | `delete_sub_item` |
| `create_variable` | `delete_variable` |
| `create_questionnaire_variable` | `delete_questionnaire_variable` |
| `create_lookup` | `delete_lookup` |
| `create_ai_lookup` | `delete_ai_lookup` |
| `create_complete_action` | `delete_complete_action` |
| `create_service_integration` | `delete_service_integration` |

Three further creation tools appear in the connector's list: `create_survey`, `create_logic`, and `create_collector`. On the deletion side there is also `delete_creative`.

The retrieval group includes two tools, `get_ai_lookup_request` and `get_ai_lookup_response`.

One naming detail is easy to miss. Answer items are added with `add_answer_item`, using the verb "add," while the other creation tools begin with "create." Their removal tool follows the usual pattern as `delete_answer_item`.

These tools sit behind a broad scope. The connector's marketplace listing says that Claude can build, through conversation, anything from a simple contact form to complex questionnaires with conditional branching and validation.